**`train_queries.json` and `validation_queries.json`**

`train_queries.json` and `validation_queries.json` are two files that can hold the split eval queries for optimizing an Agent Skill's `description`. The first contains the train set, which guides revisions, and the second contains the validation set, which checks generalization. The trigger eval script is run against each file separately. Both sets need a proportional mix of should-trigger and should-not-trigger queries. Shuffle the queries randomly, then keep the split fixed across iterations so results stay comparable.